**The model x effort x thinking sweep**

The model x effort x thinking sweep is the stage of Claude API latency tuning that varies all three settings together on an eval. Each combination of the three is called a configuration. They are treated as one space because the outcome can go either way: a larger model at lower effort can beat a smaller model at higher effort on both axes, speed and quality, and the smaller model can equally come out ahead. Measuring the combinations on the workload shows which case applies.